An on-call engineer at a media startup has just connected Claude Code's OpenTelemetry metrics to the company's monitoring backend. Data is arriving, but the alert rules page is empty, and she learns about odd usage only when someone happens to open a dashboard days later.

Three alerts are common starting points for Claude Code telemetry. The first watches for cost spikes, which she can build on the `claude_code.cost.usage` metric, remembering that its values are approximate. The second flags unusual token consumption, using `claude_code.token.usage`. The third catches high session volume from specific users; `claude_code.session.count` is emitted when a session starts, and Claude Code metrics can be segmented by the standard attributes, so she can split the count per person.

With those three rules in place, a sudden jump in spend, tokens, or one user's sessions reaches her as a notification. The thresholds are hers to choose for her organization.